The night manager of a seaside hotel is happy for an agent to read the housekeeping files unattended. Moving a guest to another room is different, and she wants to say yes first. File reading is a built-in tool, room moves go through the booking system's MCP server, and printing a key card is a tool that the hotel's developer wrote.

Permission policies in Claude Managed Agents cover all three kinds of tool: built-in, MCP and custom. These settings control what happens to each call the agent makes. A call is allowed, waits for your approval, or is checked by the server.

The developer can set policies so that file reads are allowed, room moves through the MCP tool wait for the manager's approval, and the custom key-card tool gets whichever of the three treatments the hotel prefers.